**Our managed agent ran in fast mode until we upgraded its model. Why did that stop?**

Most likely the update left out `speed`. In Claude Managed Agents (beta), `speed` is a setting inside the agent's `model` field, and the value `"fast"` runs the model in fast mode at premium prices. An update to a new model replaces `model` as a whole, so omitting `speed` leaves it at `"standard"`. To keep fast mode on a model that supports it, set `speed` to `"fast"` in the `model` object next to the new model's ID. C# and Go spell the setting `Speed`. If the new model doesn't support the setting, expect a 400 error and an unchanged agent.